An insurance customer who asks a Claude-based assistant what a plan covers should get an answer drawn from the material the company supplied. Two guardrails work toward that. One compares the reply with company policies and known facts to confirm that they agree, and it is known as cross-checking information. The other anchors the reply in the provided information by means of citations and fact-checking mechanisms, and it is known as reducing hallucination.